**I figured an automated audit of my Claude eval could only catch bad questions and bad answers. Can it catch a bad grader too?**

It can. A per-case auditor is one model call per eval case, and it receives a description of how the grader decides pass/fail along with the prompt and reference answer. Three of its flags target the grader:

- `grader_too_strict`: there are clearly correct answers that the grader, as described, would reject.
- `grader_too_lenient`: there are clearly wrong answers that the grader, as described, would accept.
- `trivially_cheatable`: a shortcut satisfies the grader without solving the task.

The auditor answers yes or no for each flag and adds a one-line reason for any yes. It judges the grader from your description, so describe the actual behaviour accurately.